`model_context_window_exceeded` belongs in the stop reason handling of any application that moves from Claude Sonnet 4 to Claude Sonnet 5.6. A stop reason is the value in a Messages API response that says why the model stopped generating. Claude Sonnet 5.6 returns this one when its response fills the context window, so code written for Claude Sonnet 4 or an earlier Sonnet model, such as Claude Sonnet 3.7, needs a case for it.